**Q: I figured NVIDIA OpenShell works like a blocklist, where the agent can do whatever it wants until I write a rule against it. Have I got that right?**

A: It works the opposite way. NVIDIA OpenShell, NVIDIA's open source secure runtime for AI agents, blocks everything unless a rule allows it. It checks each tool that an agent tries to use, and it applies rules to the files, network connections and data the agent accesses. Those rules are enforced outside the agent. OpenShell also logs every decision, both what it allows and what it blocks. This account of its behavior comes from Anthropic's September 28, 2026 post on its collaboration with NVIDIA.